**Detecting a circular money-flow ring by following account links**

Money that moves through several accounts and returns to its origin shows up in the links between transactions. The Claude Cookbook's MongoDB Atlas fraud-review example for Claude Managed Agents treats this as a relationship signal and keeps it apart from the similarity ranking on purpose. Starting at account `ACC-RING-A`, it chains `sender.account_number` to `recipient.account_number` with `$graphLookup`. On the seed data this yielded `network_size=4`, `circular_flow=True` and a true `suspicious_patterns` value. The Python functions are `build_graph_pipeline` for the traversal and `summarize_ring` for the signals, where `graph_doc` is the first traversal result.

```python
build_graph_pipeline("ACC-RING-A", collection=coll.name)
summarize_ring(graph_doc, seed_account="ACC-RING-A")
```